`output_config.effort` determines how much Claude Haiku 5.5 thinks under adaptive thinking in the Messages API, for example `"output_config": {"effort": "medium"}`. Lowering the level makes Claude Haiku 5.5 think less, and on simpler requests it can skip thinking altogether. A lower level suits workloads that ran on Claude Haiku 4.5 with no thinking, or with a small thinking budget chosen to save tokens.